A developer who toggles Vim mode constantly added a log line to the script behind her Claude Code bottom bar. She expected one entry per toggle, but a quick burst of several toggles produced a single entry, and she suspected dropped events.

The Claude Code status line, the bar fed by the `statusLine` script, debounces its updates at 300ms. Debouncing means rapid changes are batched together, and the script runs once after they stop. One log entry for a burst is the expected result, and it reflects the final state.

One change bypasses the wait. If she edits the `command` value itself in her `statusLine` settings, Claude Code runs the new command right away:

```json
{
  "statusLine": {
    "type": "command",
    "command": "~/.claude/statusline.sh"
  }
}
```

Swapping that path for a different script takes effect without the 300ms delay.